**Q: New to this. How do I get the Compliance API working for our Claude Platform organization?**

There are three steps. First, contact your Anthropic account team and ask them to enable the Compliance API for your organization. Second, once it is enabled, create an admin API key. Third, use that key to query the activity feed endpoint, which serves the log of security-relevant events across your organization. The order matters, since the account team's enablement comes before you create the key and start querying the feed.